A nightly job at a construction-equipment lessor flags stale service logins by parsing the date Claude last used each one. It crashed on a login added that afternoon, and once flagged another that had just been used.

The job reads Bundle credentials from the Claude Tag API, which is in beta for Claude Enterprise organizations only. Each credential carries three RFC 3339 timestamps: `created_at` for when it was added, `updated_at` for its last change, and `last_used_at` for its last use.

Two properties of `last_used_at` explain the trouble. Until the first use it is `null`, which appears as `None` in Python and Rust, `nil` in Ruby, `Optional.empty()` in Java and `time.Time{}` in Go. It can also trail the most recent use. The job should treat the empty value as "no use recorded" and allow for lag before calling a credential stale.